Priya has just moved to a new city for a nursing job and needs a tailor who can hem a uniform. She doesn't know any shops yet, so she has no number to dial and isn't sure what to say when someone picks up.

PlaceCall, a Claude marketplace plugin that phones US businesses with an AI caller, can help before any call happens. It can suggest businesses to call for a request, and each suggestion comes with a phone number and a ready-to-use brief, the description of what the call should accomplish. One of its tools is named `suggest_places`. Priya describes the hemming job, looks over the suggested shops, and picks one. Place suggestions use prepaid credits from her PlaceCall account, and no call goes out until she confirms that specific number and brief.